A Cowork cloud session that received no message sent no OpenTelemetry data for its organization as of Claude Code 2.1.326, dated November 16, 2026. The export was held back until the first turn took place. Organizations comparing their session totals from before and after the release could see a lower figure, and the metric affected was `claude_code.session.count`.